**When to send `model-context-window-exceeded-2025-08-26`**

The header value `model-context-window-exceeded-2025-08-26` matters only for models earlier than Claude 4.5. Added as a beta header to a Claude Messages API request for one of those models, it enables the stop reason `model_context_window_exceeded`, which reports that a response filled the model's context window. Requests to Claude 4.5 and later models can receive that stop reason with no beta header.